**Retaining exact recent wording, or chatting on during a summary**

A user's latest instructions sometimes need to survive exactly as written when an application asks Claude, through the Messages API's on-demand compaction, to summarize a conversation. Condensing only older turns and placing the last few unchanged after the summary is keep-tail compaction. Letting the conversation carry on with its complete history until the summary is ready to be swapped in is background compaction. Thinking blocks inside the retained turns are not guaranteed to stay valid: they can, under stated conditions, on models that have preserved thinking.